**An agent run that continues without one MCP server's tools**

An agent built with the Claude Agent SDK keeps running even when one of its Model Context Protocol (MCP) servers, which provide external tools, demands credentials that are not available. The agent works without that server's tools. This happens when the server answers with an authorization challenge while Claude Code holds no token for it. The sign to look for is the server's reported status, which in this situation is either `needs-auth` or `failed`.